**A second attempt at a credit that didn't apply**

Time decides whether a missed credit can be recovered. Say a retry of a refused Claude request succeeded but reported `not_applied`, and two minutes have gone by. Correcting the request and sending it again can often still redeem the token. Had six minutes gone by, the answer would be `fallback_credit_token: has expired; retry without it`, and the token would have to be left off. The dividing line is the 5-minute window of fallback credit, a beta enabled by `fallback-credit-2026-07-01`.